Compaction is one way to continue a long Claude agent task when its context window is cleared, but it has an alternative: opening a brand new context window. The alternative deserves consideration because Claude's latest models, including Claude 4.6 and later, are extremely effective at discovering state from the local filesystem, and in some cases a developer may prefer to use that ability over compaction. Choosing a new window comes with a condition. The prompt should be prescriptive, spelling out how Claude is to begin.